Five hosts form one group on a firewall allowlist for Claude Desktop on third-party (3P): `pypi.org`, `files.pythonhosted.org`, `github.com`, `objects.githubusercontent.com`, and `release-assets.githubusercontent.com`. A sixth, `downloads.claude.ai`, joins the group except where `disableAutoUpdates` is set to `true`. An organization allows this group on its perimeter firewall when it enables the optional feature that depends on it, Python-based desktop extensions.